New to Rust after years in other languages, a developer on a furniture-assembly help app keeps searching for separate add-on packages whenever he wants an extra capability from Anthropic's library.

The extras are part of the `anthropic` crate, the Anthropic Rust SDK, which is in beta. They are Cargo features: named, optional parts of a crate. One command pattern turns any of them on:

```bash
cargo add anthropic --features <feature>
```

He replaces `<feature>` with the name he wants. `admin` adds the Admin API. `schemars` adds JSON schemas derived from his types, for structured outputs. `test-util` adds a mock client for tests, and `native-tls` uses the system's TLS library in place of rustls. His first need is testing, so he runs:

```bash
cargo add anthropic --features test-util
```

These four are examples, and the reference at https://docs.rs/anthropic lists further features.